Commercial counsel Aisha is finishing a deal that would move European customers' personal data to her company's US data center. The other side's lawyer asks what will cover the data once it leaves Europe.

The `compliance-check` skill in Anthropic's Legal Productivity Plugin (anthropics/knowledge-work-plugins) lists international transfers among the key obligations under the GDPR, the General Data Protection Regulation. For transfers of personal data outside the EEA, it says to ensure appropriate safeguards, and it names three mechanisms: SCCs, adequacy decisions and BCRs. Aisha's task is to make sure an appropriate safeguard of this kind is in place for the transfer.

She can describe the plan to the skill to surface regulations, approvals and risks:

```
/compliance-check We need to process EU customer data in our US data center
```

Its output is not legal advice, and current requirements should be verified with authoritative sources.